**Who reads the `name` and `description` I put on a roster agent in Claude Managed Agents, the end user or the model?**

Write them for the coordinator, the agent that delegates in a multiagent session (beta). It chooses whom to spawn from each roster entry's name and description, so say what the agent is good at and what to hand it. In the Python SDK's `client.beta.agents.create()`:

```python
name="Test writer",
description="Writes and runs tests. Give it the module path, the behavior to pin down, and the test command; it adds test files, runs them, and reports results with output.",
```

Names must be unique across the roster, and no agent should be named `self`.